**Adding a style rule without losing the cache (Python)**

Students at a coding bootcamp get feedback from an assistant built on the Claude Messages API. Mid-session, an instructor decides all suggested code needs types, and the developer wants the earlier turns to stay cached.

Two pieces do this. The top-level `cache_control` field turns on automatic prompt caching, in which each request caches the conversation so far. The new rule is appended as a mid-conversation system message after the latest user turn, leaving `system` untouched.

```python
client = anthropic.Anthropic()

response = client.messages.create(
    model="claude-opus-5-6",
    max_tokens=1024,
    cache_control={"type": "ephemeral"},
    system="You are a code review assistant. Be concise.",
    messages=[
        {"role": "user", "content": "Review my parse() function."},
        {"role": "assistant", "content": "Split the parsing and validation steps."},
        {"role": "user", "content": "Now review the caller."},
        {
            "role": "system",
            "content": "From now on, every suggestion must include explicit type annotations.",
        },
    ],
)
```

The next request reads the unchanged prefix from cache. A conversation this short is below the minimum cacheable prompt length, so caching starts only once it grows.